# Repeating a Claude Tag Detach Bundle request

Detach Bundle, the beta Claude Tag endpoint in the Claude API that detaches a Bundle from a Slack channel or Slack workspace, does not report success twice for the same Bundle Target. The successful detach returns HTTP 200 with a confirmation object. A repeated detach, sent again with the same `bundle_id` and `target_id` after the Bundle has already been detached, returns HTTP 404.